A project manager needs to tell her director how the compile-error cleanup went and how much of the team's time the next stage will take. The survey build prompt in Anthropic's Claude Code Migration Kit (`05-survey-build.md`), used at Step 4, asks Claude for both pieces. First, Claude is told to stop and show the human the round-over-round error counts, where each round is one rebuild of the whole codebase.

Second, the report must end with an estimated duration for the next step, Step 5, which is hello world and then smoke. The estimate comes in two measures: wall-clock minutes and active-attention minutes. The prompt ties it to evidence, requiring that it be drawn from the rounds Claude just timed. She can take the error trend and both time figures from that one report.